A freelance developer's TypeScript agent worked well until he added one custom variable for it. After that change, the agent's process no longer had his API key or his command search path, although both were still set in his terminal.

The cause is how the TypeScript Claude Agent SDK handles `env`, the option that sets environment variables for the Claude Code process running the session. In TypeScript, `env` replaces the subprocess environment entirely, so an object with a single entry drops inherited variables such as `PATH`, `HOME`, and `ANTHROPIC_API_KEY`. The fix is to spread `process.env` first and add his own values after it:

```typescript
const options = {
  env: { ...process.env, ANTHROPIC_BASE_URL: "https://gateway.example.com" },
};
```

The Python SDK needs no such step, because it merges supplied values over the inherited environment.